**The four components of an AI governance framework**

An AI governance framework is a set of policies for how an organization uses AI. Anthropic's Enterprise AI Transformation Guide treats such a framework as a critical component of any enterprise AI transformation. Its reasoning is that carefully designed policies, balancing protection with productivity, enable innovation while managing risk. The guide lists four critical components.

*Access controls* settle who can use AI systems and what data those people can access. They are implemented as role-based permissions, which align with job responsibilities and with the sensitivity level of the information involved.

*Usage guidelines* work in two directions. They clarify which applications are acceptable, and they explicitly prohibit problematic ones. The guide offers three examples of what an organization's guidelines would prohibit: processing personally identifiable information in public AI models, making employment decisions without human oversight, and generating content that could expose the organization to legal liability.

*Quality standards* specify review requirements and accuracy thresholds. Through them an organization defines when an AI output requires human verification and when it can proceed autonomously.

*Compliance protocols* ensure that AI use meets regulatory requirements across all relevant jurisdictions. The range that the guide describes runs from GDPR in Europe to industry-specific regulations in healthcare and financial services.

Each component addresses a separate matter: the people and data involved, the permitted purposes, the handling of outputs, and the regulations that apply.